The code name of an unannounced perfume slipped past a fragrance house's filter. It sat in a document that Claude had opened with a tool, and the filter looked only at uploads.

The filter is an AI security server for Inference hooks, available only to Claude Enterprise organizations. In the transcript it receives, document text can arrive in an `attachment`, `text`, or `tool_result` block, so all three need checking. If Claude gets only an attachment's file path, the transcript holds only the text that tools return from that file.

```python
for message in frame["messages"]:
    for block in message["content"]:
        if block["type"] in ("text", "attachment"):
            scan(block.get("text") or "")
        elif block["type"] == "tool_result":
            scan(block["content"])
```

The `or ""` matters because an attachment's `text` can be `null`.